Bakers at a bread chain had Claude switched off in their early-shift Slack channel and want it to stay that way. A PHP developer tidying old Claude data is about to remove that channel from Claude Tag too, and needs to know whether the silence will last.

That depends on the workspace, because a removed channel inherits whether Claude is on. Using the Claude Tag API (beta, Claude Enterprise organizations only), call List Slack Workspaces with `include_inherited` set to `true`. The parameter is `includeInherited` in the PHP and Java SDKs and `IncludeInherited` in C# and Go. Find the channel's workspace and read its `enabled` setting (`Enabled` in C# and Go).

A value of `true` means removal would turn Claude back on, so the developer keeps the channel. This check isn't enough for a channel shared across an Enterprise Grid.